**Q: Our analysts can flag certain queries as trusted so Claude reuses them. If someone turns that ability off for the whole org, is there a record?**

There is. The ability you describe is the Claude Data certified queries setting, which lets members mark queries as trusted for Claude to reuse. Anthropic's Compliance API reports a change to it as an entry of type `claude_data_certified_queries_enabled`, inside the `updates` array of a `ClaudeOrganizationSettingsUpdated` activity from `GET /v1/compliance/activities`. The before and after states are in `previous_value` and `current_value`, optional booleans that can be null. Take care with the similarly named `claude_data_certified_queries_plugin_id`, a different entry that records which plugin holds the certified queries and uses string values.